**Is there an ngrok plugin for Claude, and what is it supposed to do?**

Yes. The ngrok plugin is listed in the Claude marketplace on claude.com, and its page has an "Add to Claude" link for adding it. The listing summarizes the plugin's purpose in one line: "Put your apps, APIs, agents and devices online securely: add login, block bad traffic, debug every request." That sentence names four kinds of things to put online (apps, APIs, agents and devices) and three jobs that go along with doing so, which are adding a login, blocking bad traffic and debugging each request.